Enabling the Compliance API from an AWS account, for Claude Platform on AWS, depends on a role and a permission. The role is Admin, used when signing in to the Claude Console from the AWS Console. The permission is the IAM action `UpdateComplianceSettings`, which the IAM policy has to allow. With both in place, open https://platform.claude.com/data-controls/compliance, the Compliance page, and switch on the control labeled **Compliance API**.